Granting `GetSession` in an IAM policy for Claude Platform on AWS opens nine read routes:

```text
GET /v1/sessions/{id}
GET /v1/sessions/{id}/events
GET /v1/sessions/{id}/events/stream
GET /v1/sessions/{id}/resources
GET /v1/sessions/{id}/resources/{id}
GET /v1/sessions/{id}/threads
GET /v1/sessions/{id}/threads/{id}
GET /v1/sessions/{id}/threads/{id}/events
GET /v1/sessions/{id}/threads/{id}/stream
```

The event stream is the session's conversation history, so whoever holds this action can read that history as well as the events of each thread, the session's resources and its metadata.